**How can I find out which people in our Claude Enterprise org use the most tokens?**

Call the Claude API endpoint Get Per-User Token Usage, `GET /v1/organizations/analytics/user_usage_report`. It returns token usage per user across a date range and ranks the users by a token metric that you choose, so the heaviest consumers come first under the default descending order. Two conditions apply: your organization must be on a Claude Enterprise plan, and your API key needs the `read:analytics` scope.

```
GET /v1/organizations/analytics/user_usage_report?starting_at=2026-03-01T00:00:00Z&ending_at=2026-04-01T00:00:00Z
```

This endpoint is marked legacy. If you are building something new, use `GET /v1/organizations/analytics/usage` in the Usage and Cost Analytics API instead.